After running a new antibody panel for the first time, a flow cytometrist turned single-cell researcher wants a quick look at whether the protein counts seem sensible, including the control antibodies in the panel.

The totalVI reference in the scvi-tools skill of Anthropic's Bio-Research plugin does two checks for protein quality control of CITE-seq data (RNA plus surface proteins). It prints the minimum and maximum total protein counts per cell, and it prints the mean count of every protein whose name contains "isotype" or "control", because isotype controls should have low counts:

```python
protein_counts = adata.obsm["protein_expression"]
print(f"Protein counts per cell: min={protein_counts.sum(1).min():.0f}, max={protein_counts.sum(1).max():.0f}")

protein_names = adata.uns["protein_names"]
for i, name in enumerate(protein_names):
    if 'isotype' in name.lower() or 'control' in name.lower():
        print(f"{name}: mean={protein_counts[:, i].mean():.1f}")
```

Names are lowercased before matching, so capitalization in the panel does not matter.